**Why a per-product breakdown differs between analytics endpoints**

Sending `group_by[]=product` or a product filter to the Claude API's `/apps/chat/projects` analytics endpoint gets the request rejected, because that endpoint has no product dimension. The `/plugins` endpoint never shows `chat` or `office_agent`, since plugin attribution exists only for `cowork`, `claude_code` and `chat_cowork_unified`. All of these strings come from one list, the canonical Cost & Usage product names, which comprises `chat`, `claude_code`, `cowork`, `office_agent` and `chat_cowork_unified` (Chat and Cowork unified).